Google Docs cataloging, an option for Claude Enterprise that Anthropic described on April 15, 2025, uses secure retrieval augmented generation techniques. These let Claude search across an organization's documents without requiring the user to specify exact files. Anthropic describes the feature as having enterprise-grade security that keeps data within the organization's control, and says that Claude maintains the confidentiality of the organization's knowledge while delivering precise answers.